**The `thinking-display-updates-2026-08-18` beta header**

`thinking-display-updates-2026-08-18` is the beta header for progress updates, the short notes that supported Claude models, such as `claude-opus-5-6`, write before tool calls. The feature is in beta on the Claude API, Amazon Bedrock, Claude Platform on AWS, Microsoft Foundry, and Claude Models on Google Cloud in both its Anthropic managed and Google managed forms. On Amazon Bedrock's bedrock-runtime, the beta value goes in the `anthropic_beta` array of the request body. Progress updates are ZDR eligible, with restrictions for Covered Models.